**Can I delete a Managed Agents environment whenever I like? Using Go.**

Only when no sessions reference it. In the Managed Agents beta, a session is tied to an environment through its `EnvironmentID`, and an environment that a session still references can't be deleted. Once that condition is met, the Anthropic Go SDK call is:

```go
_, err = client.Beta.Environments.Delete(ctx, environment.ID, anthropic.BetaEnvironmentDeleteParams{})
if err != nil {
    panic(err)
}
```

The arguments are the context, the environment ID and an empty `anthropic.BetaEnvironmentDeleteParams{}`. If sessions still use the environment and your aim is to stop it from being changed, archive it with `client.Beta.Environments.Archive` instead. An archived environment becomes read-only and its existing sessions continue.